**Q: Our best rep has a phrase she uses on nearly every call, and I love it. How confident will Brand Voice be about it?**

If it comes from her alone, the rating is Medium. The Brand Voice plugin, Tribe AI's plugin for Claude Cowork, scores Language Patterns drawn from call transcripts by how widely they appear. High needs the pattern in 5+ calls across multiple speakers. A pattern seen in 3-4 calls, or one coming from a single top performer, is Medium. Anything observed in only 1-2 calls is Low. Her phrase would need to show up in 5+ calls across multiple speakers before the section could be rated High.